Someone whose team uses Claude in Slack may want to learn where to hand it work, how to steer and correct it, and which habits help both the individual and the team get more from it over time. Claude Academy teaches these topics in 2.5 hours, across 11 lessons and 1 quiz. The course is named "Introduction to Claude Tag," after Claude Tag, Anthropic's product for a team's Slack workspace.